On the dashboard of a podcast-ad placement tool, a job limited to $1.00 shows a cost of exactly 100 cents and is still issuing requests. The developer suspects that the limit has failed.

Rounding can explain it. In Claude Managed Agents (beta), a session budget is enforced against the exact, unrounded list cost, which is the session's consumption priced at public list rates. The `list_cost` values reported on the session and its events are whole cents, rounded to the nearest cent. A reported figure can thus sit up to half a cent above or below the exact one. A true total of 99.6 cents reads as `"100"` while remaining under a cap of `"100"`.

Comparing `list_cost` with `max_list_cost` is an unreliable test for a pause. The session going idle with a `stop_reason` of `budget_reached` is the signal to display.